The owner-wildcard form `"owner/*"` in a `github` entry of Claude Code's managed-only `blockedMarketplaces` setting blocks every plugin marketplace repository that belongs to one GitHub owner. It requires Claude Code v2.1.223 or later. Replace `owner` with the name of the GitHub owner and put the entry in `managed-settings.json`:

```json
{
  "blockedMarketplaces": [
    { "source": "github", "repo": "owner/*" }
  ]
}
```